A musical instrument retailer does its AI work on Microsoft Foundry. Its lead engineer has drafted a plan to run the store's merchant assistant from Claude for commerce, the open-source commerce agent blueprint, on Claude Managed Agents and to point it at Foundry.

That pairing doesn't match how the blueprint is laid out. Claude for commerce implements each agent three ways: on the Messages API, on the Claude Agent SDK, and on Claude Managed Agents. The Claude Managed Agents path runs on the Claude API. Microsoft Foundry, Amazon Bedrock, Claude Models on Google Cloud (Google managed), and your own gateway are options of the Messages API and Agent SDK runtimes.

The engineer therefore has a decision to make. Keeping Claude Managed Agents means running on the Claude API, and staying on Foundry means picking the Messages API runtime or the Agent SDK runtime.